Likelihood of confusion is the measure that sets the order of the results, and a legal rationale accompanies each one. That is how Haloo describes the ranking of the conflicts that its trademark search finds in live global registries. The description comes from Haloo's listing in the Claude marketplace, Haloo Trademark Clearance, which offers the search directly in Claude.